Priya, a data analyst who writes the occasional script with Claude Code, dislikes editing JSON by hand. A colleague told her there is a switch for whether Claude's file edits can be undone, but she scrolled through the settings menu looking for the key name and found nothing that matched.

The menu shows a label instead of the key. When she runs `/config`, the row she wants is **Rewind code (checkpoints)**. It corresponds to `fileCheckpointingEnabled`, the setting that has Claude Code snapshot the files Claude edits so that `/rewind` can restore them. Toggling the row writes the key to her user settings, `~/.claude/settings.json`, so she never opens the file herself. The setting is on by default; switched off, an interactive terminal session takes no snapshots and `/rewind` can't restore files.